**Opening an invoiced organization's app to customers**

Suppose your Linked billing app (Claude Platform OAuth, beta) has finished testing and you want eligible customers to link it. If Anthropic invoices your organization for API usage, the setup known as invoiced billing, you do this with one button and one dialog box in the Claude Console. Both carry the same label: the first click is **Publish app**, and the second is **Publish app** inside the dialog box that appears.